**Getting `400` "Workspace limit reached" when creating a workspace**

*Our automation has been creating Claude Platform workspaces for a long time and now it fails. Do old archived ones eat into the quota?*

They don't. By default, an organization can have up to 1,000 workspaces, and two kinds are excluded from the count: archived workspaces and the default workspace. The `400` error with the message `Workspace limit reached` is what you get when you try to create a workspace at the limit.

Since archived workspaces don't count, archiving ones you've finished with makes room. If you need more than the limit allows, contact your account team.